**Version `0x02` leaves without `user_profile_id`**

A version `0x02` leaf does not need a `user_profile_id`, the optional field of that version. In the Access Transparency transparency log (beta, Claude Compliance API), a leaf is the entry for one event and its version is the field schema it was written under. The log, and not the event's content, determines that version. After an organization's log begins writing a version, each new leaf gets it until the log starts on the next one, including events that have none of the version's optional fields.